**Linking a React view to its data in the email agent**

To render stored data in chat, the email agent in anthropics/claude-agent-sdk-demos needs both the rendering code and a statement of which data it draws on. Its specified component system therefore takes two exports from each TypeScript component file. The rendering code is a React component exported as `Component`. The descriptive half is exported as `config`, typed `ComponentTemplate`, and has four fields: `id`, `name`, `description` and `stateId`. The link to the data is `stateId`, so a spending chart built on the financial dashboard state pairs these values:

```typescript
id: "spending_chart",
stateId: "financial_dashboard"
```